**Approvals at my company can sit overnight. Would a Claude Managed Agents session with async tools rack up runtime the whole night?**

It depends on what else is happening in the session. Claude Managed Agents (beta) accrues session runtime while the session's status is `running`. With async tools, where the agent calls tools from scripts and continues other work, a call that waits on your client accrues no runtime once nothing else runs and the session is idle. An overnight approval with nothing else running accrues none after the session goes idle.

The picture changes when other work keeps the session `running`. Time in which the agent only waits for a script, or for a call that the server runs, counts as runtime even though the agent is doing nothing but waiting.